**Q: Something unexpected blew up inside my MCP server while it was handling a request. Which error code am I supposed to return for that?**

Use `-32603`. Model Context Protocol (MCP) version 2026-07-28 calls this JSON-RPC error `InternalError`. It indicates that an internal error occurred on the receiver, and it is returned when the receiver encounters an unexpected condition that prevents it from fulfilling the request. A minimal error object looks like this:

```json
{
  "code": -32603,
  "message": "Internal error"
}
```

As with other MCP errors, `message` SHOULD be a concise single sentence, and the optional `data` member can carry extra information that you define. The code describes a failure on the receiving side. When the trouble is that the method parameters are invalid or malformed, the matching error is `InvalidParamsError` with code `-32602`.